**Q: My tool takes an integer `a` and a string `name`. Assigning `tu.Input["a"]` to an `int` won't compile in my C# Claude project. What's missing?**

The value still has to be extracted. In a beta response from the Anthropic C# SDK, `BetaToolUseBlock.Input` holds the arguments of Claude's tool call as `IReadOnlyDictionary<string, JsonElement>`, so indexing by name yields a `JsonElement`, not an `int` or a `string`. Follow the lookup with the `JsonElement` method for the type you expect:

```csharp
if (block.TryPickToolUse(out BetaToolUseBlock? tu))
{
    int a = tu.Input["a"].GetInt32();
    string s = tu.Input["name"].GetString()!;
}
```

In this code, `block` is one `BetaContentBlock` from the `Content` of a `BetaMessage` returned by `client.Beta.Messages.Create`.